`"predefined_agents": [{"type": "self"}]` is the one-entry roster with which multiagent delegation begins in Claude Managed Agents (beta). With it, the coordinator (the agent that the session runs) passes self-contained sub-tasks to copies of itself and merges what they report. It suits work that splits into independent pieces. It is not meant for spawning extra solvers or checkers that redo or grade the same answer. In the Python SDK, the roster goes in the `multiagent` argument of `client.beta.agents.create`:

```python
multiagent={"type": "multiagent_20261001",
            "subagents": {"type": "enabled", "predefined_agents": [{"type": "self"}]},
            "workflows": {"type": "enabled"}}
```